During testing at an advertising agency, a developer zips up a restricted pitch deck, uploads the archive to Claude, and watches the label filter let it pass. The same filter has nothing to say about screenshots.

Both cases come from one answer in Inference hooks, the Claude Enterprise feature that holds uploads for your AI security server's verdict. In file checks (beta), the file frame describing an upload can report `sensitivity_labels.type` as `not_applicable`. Anthropic doesn't read Microsoft Purview sensitivity labels from that kind of file, images and text files being examples. A person can also cause the answer, as the developer did by placing a labeled file inside a ZIP file.

Labels give no information here. The agency's server should choose allow or deny from the frame's other fields, and from the file's content if **Send file content** is on and the content is sent.